Claude Cowork, in Anthropic's "The Founder's Playbook: Building an AI-Native Startup," is the Claude surface for research, analysis, or a finished doc, deck, or spreadsheet built from a founder's files and systems. The guide credits its folder access, connectors, skills, and scheduled runs. Examples include turning a folder of customer call transcripts into a themed findings doc, building a competitive landscape from a dozen vendor sites before a fundraise, and running a standing Monday-morning task that pulls metrics from connected tools and drops a weekly KPI brief into a shared folder.